A harness that sends one Claude API conversation to a fallback model, a cheaper model or an older model may find that earlier reasoning goes unused even though the history is untouched. Under preserved thinking, this happens when the receiving model cannot read the thinking blocks already in the conversation. No `pattern` names the cause and no header accompanies it, and nothing in the messages was edited. The model check, which compares the reading model with the producing model, reports this case as `model_binding_mismatch`.